A string comparison keeps failing good answers in Devon's test suite for an internal Q&A tool. Whenever the tool rephrases the reference text or adds a helpful sentence, the test goes red.

Using a Claude model as a judge suits this problem, because a judge can grade substance instead of wording. The Claude Cookbook guide to retrieval augmented generation (RAG), published in July 2024, recorded such an evaluation with Claude 3.5 Sonnet as judge. It compared each Generated Answer with a reference Correct Answer and marked it correct when the phrasing differed or extra detail appeared, on two conditions: nothing contradicted the Correct Answer, and no critical information was missing. One answer on streaming in Python added a code example and further context, and it still passed.

Devon can replace the exact match with a judge that applies those same two conditions.